**When a session belongs to an agent and several people talk to it, can I tell from the Compliance API transcript who sent each message?**

Sometimes. In a remote session transcript (Claude Enterprise only, from `/v1/compliance/apps/sessions/remote/{session_id}/messages`), messages carry a `sent_by_user_id` field. On agent-owned sessions, it records the user who sent a particular `user` message, provided the message can be attributed to one.

In every other case the field is `null`. That includes all `assistant` messages, user messages in sessions that aren't agent-owned, and user messages with no attributable sender. Your code should handle a missing sender on any message instead of expecting one for every `user` turn.